**What "embedding similarity" means in a legal summary evaluation**

*Newcomer question. Our evaluation spreadsheet for Claude's legal summaries has a column called "cosine similarity." What is being compared, and is high good?*

High is good. That column reflects contextual embedding similarity. An embedding is a vector representation of a text, and this metric creates one for the summary Claude generated and another for the reference summary. The similarity between the two vectors is then calculated, often with cosine similarity, though that is the common choice rather than the only one. A higher score indicates that Claude's summary captures the semantic meaning and context of the reference. That holds even if the exact wording differs, so a summary can score well while phrasing the same lease terms in other words.